Upgrading an integration from Claude Sonnet 4.6 to Claude Sonnet 5.6 changes who controls the amount of thinking. A manually supplied budget (`budget_tokens` with `thinking.type` "enabled", known as extended thinking) is already deprecated on Sonnet 4.6 and Claude Opus 4.6, and models released after them do not accept it. In the latest lineup the model picks how much to think, with effort as the developer's steering control. The name for this is adaptive thinking, and it stays always on for Sonnet 5.6, Claude Opus 5.6 and Claude Fable 5.2.